`anthropic-beta: ce-claude-code-managed-settings-2026-10-06` is the beta header that every request to Delete RBAC Group Claude Code Managed Settings must carry. The endpoint deletes an RBAC Group's Claude Code managed settings and belongs to the Claude Code Managed Settings API, a beta for Claude Enterprise organizations only. Leaving the header out produces a `404`. The same status comes back when the calling organization is not enabled for this beta.

```bash
-H 'anthropic-beta: ce-claude-code-managed-settings-2026-10-06'
```